**Worked example: five proposals meet one ceiling**

Suppose proposals are on for a profile in the `openshell-policy` quickstart (anthropics/claude-quickstarts), running OpenShell 0.1.2. A blocked agent proposes network rules, and `agentpolicy` has OpenShell's prover compare each with the ceiling, the signed limit on that agent's access. The outcomes below do not depend on the review mode.

1. **A rule for a host the ceiling omits.** It is outside the ceiling and is rejected. No mode lets anything past the ceiling.
2. **A broad allow trimmed with `deny_rules`.** The prover would subtract the denies, even one with no path, which OpenShell does not enforce. `agentpolicy` therefore drops them before the proof, and the rule must fit the ceiling on its allows alone. Deny rules belong in the ceiling only, where each needs a method and a path; otherwise every proof against that ceiling fails.
3. **A rule with `enforcement: audit`.** The prover answers `unsupported`, as it does for no enforcement or `tls: skip`, and the proposal is left for a person. Query-parameter rules and GraphQL, MCP or JSON-RPC options, which are `unsupported` or not translated, end the same way.
4. **A rule using `allowed_ips`.** The prover passes it, but `agentpolicy` still leaves it for a person.
5. **A rule reaching a host and port in the profile's `revoked.txt`,** the list of destinations taken back. It waits for a person as well.

Two more shapes are worth knowing. A path with a wildcard in the middle, such as `/repos/*/x/**` against a wildcard ceiling, may time out, in which case `agentpolicy` tries again before leaving it for a person. `credential_binding` is neither checked by the proof nor used by `agentpolicy`.